**Connecting Google or Entra to the Claude apps gateway**

Signing developers in to a Claude apps gateway through Google or Entra calls for a provider-specific line in the OIDC configuration. An organization that uses Entra app roles points the gateway at the claim named `roles` rather than `groups`, through the `groups_claim` key:

```yaml
oidc:
  groups_claim: roles
```

With Google as the identity provider, the example `gateway.yaml` supplies two extra parameters, `access_type: offline` and `prompt: consent`, through the `extra_auth_params` key:

```yaml
oidc:
  extra_auth_params: { access_type: offline, prompt: consent }
```